The Owner's comparison, the last step of a Claude Enterprise MCP tunnel check, has two cases that call for action, taken in order:

1. **A certificate or token is unknown:** no cluster or host uses it, and no Owner recognizes it.
2. **Your CA was revoked:** calls fail until that certificate authority (CA) is replaced.

The Owner follows only the first case that applies. It is also possible that neither applies.